A survey analyst is cautious about letting an assistant touch live forms. Before connecting anything, he asks which operations can remove things and which only fetch information.

The Ninout connector for Claude lists these deletion tools:

```
delete_question
delete_answer_item
delete_sub_item
delete_variable
delete_questionnaire_variable
delete_lookup
delete_ai_lookup
delete_complete_action
delete_service_integration
delete_creative
```

Its listed retrieval tools include two for AI lookups:

```
get_ai_lookup_request
get_ai_lookup_response
```

Most deletion tools pair by name with a creation tool, such as `delete_question` with `create_question` and `delete_answer_item` with `add_answer_item`. Knowing these names lets the analyst see that Claude, working through the Ninout connector, has tools to remove form elements as well as to add them. The connector works with Ask One, CREATIVE SURVEY, and Fan Fan Fan accounts that have a contract for the Ninout MCP option.